Deploying a Claude Enterprise MCP tunnel through Docker, Helm, or Argo CD doesn't validate release signatures, because none of those tools checks them. A signature check is consequently required ahead of every install and every upgrade. The signatures come from Anthropic's release workflow and cover the Helm chart together with both images: `tunnel-client` and the proxy image, `tunnel-gateway`.